`campaign-check` is a skill in the PaidSync plugin from the Claude marketplace, and it applies on any platform. It is used when a campaign is not spending or has 0 impressions, when an ad was disapproved, when an account is suspended, or when a payment failed. The skill is also used to check a campaign before launch.